# Decision guide: where to run /ship in Claude Code

With `/ship`, Claude Code opens a pull request or merge request, and Claude reviews your change and goes on working on the request from your session, an activity known as a watch. The command supports GitHub, GitLab, Bitbucket, and Azure DevOps. It isn't offered in every place where Claude Code runs, so use these cases to choose where to type it.

**Are you in a cloud session?** When `/ship` is absent from the `/` menu, starts `/code-review` as you type it, or returns `Unknown command: /ship`, the command isn't available in that session. Switch to your local clone of the repository and run `/ship` from the Claude Code CLI.

**Are you in the Desktop app with a third-party provider?** In that combination `/ship` can be off, and so can `/steward`, the command that starts a watch on an already open pull request. Run them from the CLI.

**Did you pass the command to `claude -p`?** That kind of session won't start it. You will see:

```text
Nothing started. Claude Code's built-in /ship doesn't start in this kind of session
```

The same refusal applies to `/steward`. Open a terminal, run `claude`, and type the command at the prompt.

**Are you already in the CLI on your own machine?** If the same signs of a missing command appear there, begin by running `claude update` in your shell, then quit and start `claude` again.